A real estate listing tool has one shared helper that builds every Claude API request. After a developer added a line to it choosing US processing, the description writer on Claude Opus 5.6 kept working, but an old tagging job on a model from before Claude 4.6 began failing with 400 errors.

The added parameter, `inference_geo`, controls where model inference runs and is supported only on Claude 4.6 and later models. Older models don't accept it, and any request to them that includes it returns a 400 error. He has two fixes: make the helper omit `inference_geo` for the older model, or move the tagging job to a supported model such as `claude-sonnet-4-6`. Billing differs between the options. Older models stay at standard pricing, while `inference_geo: "us"` on Claude 4.6 and later is priced at 1.1x.